**A `text` block as the report of an empty search**

In a custom tool that normally returns `search_result` blocks (citable passages for the Claude Messages API), a plain `text` block is the recommended output when the search fails or finds nothing. Raising an error is discouraged. Given the text, Claude, for example `claude-opus-5-6`, explains the empty result to the user and the conversation carries on. The block stands without any `search_result` beside it, as the two types cannot share a tool result.

```json
{
  "type": "tool_result",
  "tool_use_id": "toolu_01A09q90qw90lq917835lq9",
  "content": [{ "type": "text", "text": "No results found." }]
}
```